**`CLAUDE_CODE_SKIP_AWS_CRED_CACHE`**

`CLAUDE_CODE_SKIP_AWS_CRED_CACHE=1` turns off the reuse of cached AWS credentials in Claude Code on Amazon Bedrock. By default Claude Code resolves the AWS default credential provider chain once and keeps the result in memory. With this variable set, every API request resolves the chain, and those resolves aren't subject to the 60-second limit that applies when filling the cache.

```bash
export CLAUDE_CODE_SKIP_AWS_CRED_CACHE=1
```